# Review comments on a draft Claude Code managed settings change

An administrator proposed new managed settings, the policy an organization deploys to its Claude Code users. The draft contained these two keys:

```json
{
  "allowedProviders": [],
  "availableModelsMatch": "exact"
}
```

It also had an `availableModels` list that omitted `claude-opus-5-5`, the model the Default option resolves to for these users, and it set `strictPluginOnlyCustomization` with `mcp` locked.

**On `allowedProviders`.** Blocking. An empty list allows no provider, and users will see `Your organization's managed settings allow Claude Code to use no API provider at all (allowedProviders is an empty list), so it cannot start on this machine.` Filling it only with entries Claude Code doesn't recognize changes the parenthetical to `(allowedProviders lists only unrecognized entries)`.

**On `availableModelsMatch`.** Please confirm that a listed model can serve as the default. With `"exact"` matching, the default model omitted and no model left to step down to, sessions that would start on Default exit at startup:

```text
Claude Code can't start: your organization allows only the models listed in "availableModels", and none of them can be used as the default model (claude-opus-5-5 isn't listed). Ask your administrator to update "availableModels".
```

**On locking `mcp`.** This blocks servers configured in `~/.claude.json` and `.mcp.json`. Users who try to reconnect one in `/mcp` get `MCP server <name> is blocked by enterprise managed policy`. Support staff should know that three other settings give identical text: a matching `deniedMcpServers` entry, an `allowedMcpServers` list the server doesn't match, and `disableClaudeAiConnectors` for a claude.ai connector.